The unified Claude experience, which combines Claude chat and Claude Cowork, became available to Claude Enterprise organizations that use customer-managed encryption keys (CMEK) or a HIPAA-ready configuration, Anthropic said in a December 15, 2026 update. With CMEK, an Owner can turn it on directly. With a HIPAA-ready configuration there are two steps: the Primary Owner first applies the unified HIPAA configuration, and then an Owner can turn it on.